**Worked example: watching a Managed Agent forget**

Anthropic's "Agents that remember" workshop shows that Managed Agents sessions are isolated by design, using two sessions and no memory store. Both sessions use the same agent and environment, whose IDs the workshop's bootstrap script provides as `$AGENT` and `$ENV`. The commands use the preview `ant` CLI.

Session A is where the agent is told something new. Creating it with `--format json` and piping to `jq -r .id` captures the session ID:

```bash
SES_A=$(ant beta:sessions create --agent "$AGENT" --environment-id "$ENV" \
  --title "Write test (no memory)" --format json | jq -r .id)
```

A second terminal live-tails the agent's responses, which arrive as an SSE stream of events:

```bash
ant beta:sessions:events stream --session-id "$SES_A" --max-items -1 --format pretty
```

Back in the first terminal, a `user.message` event carries sample information about a talk the user attended, along with a notes link, https://example.com/notes/cma.

Session B, titled "Recall test (no memory)", is created the same way as `SES_B` and streamed the same way. It receives the question:

```bash
ant beta:sessions:events send --session-id "$SES_B" \
  --event '{"type":"user.message","content":[{"type":"text","text":"What features did they announce at the CMA talk? Give me the go link for my notes."}]}'
```

The agent has no idea. Without a memory store each session is a silo, so the details given in Session A do not reach Session B. The workshop names this result the "goldfish" baseline.